**I mistyped a secret's variable name in my vault. Can I rename it, and why did re-adding a different credential give a 409?**

Both questions concern credential keys in Claude Managed Agents (beta) vaults. MCP credentials are keyed by `mcp_server_url`, and environment variable credentials are keyed by `secret_name`.

Keys can't be edited. To correct a `secret_name` or point at a different `mcp_server_url`, archive the credential and create a new one with the right value.

A key must also be unique among the vault's active credentials, and creating a duplicate returns a 409. If an active credential already uses `NOTION_API_KEY`, a second with that name is refused. When the goal is only a new secret value, update the existing credential, because secret values can be changed.